Tagging feedback from a library's book-reservation site, Amara hesitates over two comments. One patron could not find the search box and another got irrelevant results. She could file both under one broad label or give each its own.

The thematic analysis method in the synthesize-research skill points to separate labels at this stage. The skill belongs to the product-management plugin in Anthropic's anthropics/knowledge-work-plugins repository. Its initial coding step means going through the data systematically and tagging each observation, quote or data point with descriptive codes. The advice is to be generous with codes, for a stated reason: "it is easier to merge than to split later."

Combining comes in the next step, theme development, where related codes are grouped into candidate themes. A theme captures something important about the data in relation to the research question.